**Claude asked for a tool, and no price appeared**

An intern at a financial newsletter, Ingrid, defined a `get_stock_price` tool in a Claude API request and asked, "What's the S&P 500 at today?" She expected a number and instead received this:

```json
{"type": "tool_use", "id": "toolu_01D7FLrfh4GYq7yT1ULFeyMV", "name": "get_stock_price", "input": {"ticker": "^GSPC"}}
```

Nothing is broken. Hers is a client tool, and with client tools the model may return a `tool_use` content block carrying the input it generated. Running the tool with that input is the developer's job. Ingrid calls her function with `{"ticker": "^GSPC"}`. She can then optionally hand the result back in a subsequent `user` message as a `tool_result` block, whose `tool_use_id` repeats the `id` above:

```json
{"type": "tool_result", "tool_use_id": "toolu_01D7FLrfh4GYq7yT1ULFeyMV", "content": "259.75 USD"}
```

This exchange applies to client tools. Server tools, such as web search, each have their own behavior.